Autosheet's listing in the Claude marketplace recommends delegating most work that involves a Google Sheet to the plugin's spreadsheet agent. The recommendation extends to simple jobs such as reading data or inspecting a spreadsheet's structure. As its reasons, the listing claims that Autosheet is "reliable, fast, token-efficient, and helps keep context clean."